**How Anthropic frames permissions for analytics in Slack**

When one service account answers data questions for many people and there is no per-user row-level security, whatever the account can read is open to anyone in the channel. Anthropic's data team sums up its stance by regarding such an agent as a read replica of the governed warehouse that is shared among its users, and it tries to set scope on that basis. The team stated this view on August 13, 2026 about the data analytics agent it runs on Claude Tag.